**Q:** First time touching Anthropic's Admin API. I have an admin key in an environment variable and want per-day usage for January 8 to 15, 2025. Where do the dates and the key go?

**A:** The dates are query parameters, `starting_at` and `ending_at`, and the Admin API key travels in the `x-api-key` header. Adding `bucket_width=1d` gives one bucket per day across the 7 days:

```bash
curl "https://api.anthropic.com/v1/organizations/usage_report/messages?\
starting_at=2025-01-08T00:00:00Z&\
ending_at=2025-01-15T00:00:00Z&\
bucket_width=1d" \
  -H "anthropic-version: 2026-10-21" \
  -H "x-api-key: $ANTHROPIC_ADMIN_KEY"
```

This is the usage endpoint of the legacy Usage and Cost API, supported for Claude Console organizations. A workspace-scoped key won't authenticate here. If this script is the start of a new integration, build it on the Usage and Cost Analytics API, which is in beta.